**A glossary for Enterprise Frontier Safeguards workspaces on Claude Platform on AWS**

Enterprise Frontier Safeguards (EFS) is in beta. These terms appear when you turn it on for a workspace in the Claude Console.

**Sealed Safety Data storage.** The workspace setting that names the destination for Sealed Safety Data, meaning prompts, responses and model reasoning encrypted in Anthropic's format. Owning the bucket does not let your team read this data. Before the bucket selection takes effect, it might land in Anthropic-managed storage, even when the workspace is new or the organization has a Legacy Zero Data Retention (ZDR) arrangement.

**Safety Case and Transcript storage.** The setting that names where Anthropic delivers Transcripts and Safety Cases for your team to read. EFS requires a bucket here even if the Console marks the setting as optional. Leaving it blank might make the save fail or leave Anthropic Human Review on. A saved bucket can't be cleared while the workspace is on EFS, and moving to another bucket begins with a request to your Anthropic account team.

**Anthropic Human Review.** Review of prompts and responses by a small, specialized team at Anthropic. Saving EFS turns it off for the workspace, and under EFS it is always off. Once the change takes effect, that team stops reviewing new prompts and responses, and your team reviews Safety Cases.

**Access Transparency.** A record of Anthropic personnel access to the data it covers. Enabling EFS turns it on for the workspace if it isn't on already, and you can't turn it off. It can't turn on while the Compliance API is off, so Anthropic refuses the save in that state.

**Encryption key.** The setting for an optional customer-managed key. Without one, an Anthropic-managed key is used. Attaching your own is permanent and turns off some features, so read the limitations of customer-managed keys before saving.